**Q: How long does it take a person to pull registry data out of a patient chart, and what is that job called?**

The job is called clinical data abstraction: turning patient records into registry-ready data. Trained abstractors read through charts, interpret physician notes, reconcile conflicting documentation and apply clinical judgment where the record isn't clear. Anthropic's April 8, 2026 article on Carta Healthcare, whose Lighthouse platform uses Claude for abstraction, says a routine case can take 60 minutes and a complex one can take five or six hours. For a large health system, the article says, that adds up to more than 11,000 hours of skilled labor annually for a single registry program.